**Am I right that if a learning component limits things like which denominators are in play, the check-for-understanding items have to stay inside those limits?**

Yes. In the k12-check-for-understanding skill from anthropics/k12-teacher-skills, learning components are the granular learning targets that make up a math standard, retrieved from the Learning Commons Knowledge Graph. Any constraints a component carries bind item design. The skill names number ranges, denominator sets, operation types and representational forms as examples of such constraints. So if a component specifies a particular set of denominators, the items Claude writes for the formative check must respect that set.